**Q: Claude Code 2.1.260, paid plan. Fable 5.1 works, Fable 5.2 is nowhere. Why?**

Your version is too old for that model. Each Claude Fable model has its own minimum Claude Code version:

- Claude Fable 5.2: version 2.1.321 or later
- Claude Fable 5.1: version 2.1.255 or later
- Claude Fable 5: version 2.1.170 or later

Version 2.1.260 clears the minimum for Fable 5.1 and Fable 5 but falls short of the one for Fable 5.2. Updating to 2.1.321 or later meets the requirement for all three. If Fable 5.2 is still missing afterward and you're on a Team or Enterprise plan, your organization may not have enabled it, since an owner controls which models are available.